**Slack errors in the Daily brief quickstart**

`not_authed`, `invalid_auth` and `not_in_channel` are Slack errors with distinct causes in the Daily brief quickstart for Claude Managed Agents. `not_authed` means either that no vault is attached, because `vault_ids` is empty in `deployment.md` (re-run `agents/setup.sh`), or that the credential's `allowed_hosts` does not include `slack.com`. `invalid_auth` means the token is wrong. `not_in_channel` means the bot has to be invited to the channel.